**Q: I ran `gh auth login` on our Claude Code runner host. We use Anthropic-managed git, so Claude can't touch my token, right?**

It can if a session can read it. In a Claude Code self-hosted environment (public beta, Team and Enterprise plans), Claude can use any GitHub credential readable by a session, with all the access that credential grants. With Anthropic-managed git, such a credential lets Claude reach GitHub directly instead of going through Anthropic-managed git. Keep the host's broadly scoped credentials out of a session's reach: personal access tokens, the token `gh auth login` saves for your account, and any `GH_TOKEN` in the runner's environment. Deployments without Anthropic-managed git may keep a clone credential in the image, but only a tightly scoped one.